`claude-opus-5-6` is the Claude API model ID for Claude Opus 5.6, the default model of the Opus family. It applies when a request says only "opus", with no version number, and also when the request spells out "opus 5.6". A request for "opus 5" is different, since that names a separate model, `claude-opus-5`.